**Q: Which Claude Console feature decides where my requests get processed geographically? Or is that only about storage?**

The feature is data residency, and it covers both. In a Claude Console organization, the kind used for building with the Claude API, data residency sets two things: where inference runs, meaning where Claude processes a request, and where data is stored.

How long Anthropic keeps data is a separate subject. That is data retention, covered on the "API and data retention" page, which also covers zero data retention. For questions about location, look at data residency. For questions about duration, look at data retention.